**Advisor output length depends on the workload**

Advisor output is the response that the advisor model produces when an executor model calls the advisor tool (`advisor_20260301`, beta on the Claude API). On lighter workloads it typically comes to 1,400 to 1,800 tokens. Hard reasoning tasks draw substantially longer responses, with means of ~4,200 to 5,900 tokens uncapped in Anthropic's benchmark of the tool's `max_tokens` cap. Use that benchmark to size the savings ratio a cap may bring, and do not treat its token counts as a universal baseline.